A trade-show booth assistant carries a large product catalogue, and the day's first visitor gets a slow reply. The developer's trick is to send "hi" at startup with `max_tokens: 1` and discard the answer.

The Claude Messages API has a cleaner replacement for that older workaround: pre-warming the prompt cache with `max_tokens: 0`. The API runs prefill (it processes the input), writes the cache at the `cache_control` breakpoint and returns immediately with `content: []`, `stop_reason: "max_tokens"` and a populated `usage` block. Sent at startup or on an interval, it removes cache-miss latency from the first real request. No output tokens are billed, though the normal cache-write charge applies.

`max_tokens: 0` returns an `invalid_request_error` with `stream: true`, `thinking.type: "enabled"`, `output_config.format`, `tool_choice` of `{"type":"tool"}` or `{"type":"any"}`, or inside a Message Batches request.